**Briefing: how the idea-generation skill treats short ideas**

*Subject.* The idea-generation skill in Anthropic's anthropics/financial-services repository sources both long and short stock ideas. A short idea is a bet that a stock will fall. This briefing covers the skill's short screen and the cautions that surround it.

*What the short screen flags.* There are seven signals:

- Revenue that is declining, or growth that is decelerating
- Margin compression
- Receivables or inventory rising relative to sales
- Insider selling
- A valuation premium to peers that has no justification
- High short interest (the amount of the stock sold short) paired with deteriorating fundamentals
- Accounting red flags, such as auditor changes or restatements

*The bar for conviction.* The skill holds that short ideas need higher conviction, and it gives two reasons: timing is harder, and the risk is asymmetric.

*Going against the market.* A contrarian idea, one that opposes the prevailing view, needs a catalyst, meaning an event that causes the value to be realized. The skill's wording is that "being early without a catalyst is the same as being wrong".

*Crowding.* The skill advises staying out of crowded trades, and it names three checks: ownership data, short interest and the number of analysts who cover the name. Short interest therefore appears in two roles. It is a signal in the short screen when fundamentals are also deteriorating, and it is one of the measures of crowding.

*Feedback.* The skill also recommends tracking idea hit rates over time, in order to learn which screens and approaches yield the best ideas.